**Why @-mentioning an MCP server stopped toggling it**

Enabling or disabling an MCP (Model Context Protocol) server by @-mentioning it was once possible in Claude Code. The ability was removed on January 13, 2026, in version 2.1.6, so an @-mention no longer switched a server on or off. Users were told to use a slash command instead, `/mcp enable <name>`.